`structuredContent`, the field through which an MCP (Model Context Protocol) tool returns typed output, should not be sent alone. The tool-design reference of the `build-mcp-server` skill, in the `mcp-server-dev` plugin of anthropics/claude-plugins-official, says to always include a text fallback in `content` as well. Its reason is that not all hosts read `structuredContent` yet, so the text copy provides backward compatibility.

```typescript
return {
  content: [{ type: "text", text: JSON.stringify(data) }],  // backward compat
  structuredContent: data,                                    // typed output
};
```